Working cost levers in an arbitrary sequence can leave a Claude app's team with corrupted measurements or wasted eval runs. For instance, cost figures gathered before the prompt cache has been checked may be inaccurate, since cache health determines whether those figures can be trusted. An eval-driven cost-reduction search avoids this by prescribing a set order for its levers, and the first entry in that order is Step 0, the caching health check.